**Offering several tools to Claude Sonnet 5.5 with adaptive thinking**

In the Claude API, a tool is a function in the application that Claude can ask to have run. Claude knows it through a definition with three fields: a `name`, a `description`, and an `input_schema` describing the arguments. The schema has `"type": "object"`, a `properties` map that names each argument, and a `required` list.

When one request should make more than one tool available, all the definitions go into a single list, which is passed as `tools=tools`. The Claude Cookbook notebook "Extended thinking with tool use" does this in its multiple-tool-calls example, which gives Claude Sonnet 5.5 two mock tools and displays the model's thinking as it works out which of them it needs and in what order. In the Anthropic Python SDK:

```python
import anthropic

client = anthropic.Anthropic()

tools = [
    {
        "name": "weather",
        "description": "Get current weather information for a location.",
        "input_schema": {
            "type": "object",
            "properties": {
                "location": {
                    "type": "string",
                    "description": "The location to get weather for.",
                }
            },
            "required": ["location"],
        },
    },
    {
        "name": "news",
        "description": "Get latest news headlines for a topic.",
        "input_schema": {
            "type": "object",
            "properties": {
                "topic": {"type": "string", "description": "The topic to get news about."}
            },
            "required": ["topic"],
        },
    },
]

response = client.messages.create(
    model="claude-sonnet-5-5",
    max_tokens=16000,
    thinking={"type": "adaptive", "display": "summarized"},
    output_config={"effort": "xhigh"},
    tools=tools,
    messages=[{"role": "user", "content": "Should my outdoor London tech meetup move indoors?"}],
)
```

Thinking on Claude Sonnet 5.5 is adaptive, and `effort` controls how hard the model thinks. At lower effort it may skip thinking on easy requests, so the example sets `"xhigh"` to get thinking blocks reliably. Setting `"display": "summarized"` returns a summary of the reasoning, whereas the default on this model, `"omitted"`, returns thinking blocks with empty text. Thinking tokens count toward `max_tokens`, which is why the limit of 16000 leaves headroom. No beta header is needed for the model to think between tool calls.